A solo founder is sketching a chat product and dreads setting up tables for messages and picking a library to manage conversation state. The road trip planner quickstart in Anthropic's `anthropics/claude-quickstarts` repository shows a design that has neither a chat framework nor a database. It treats a Claude Managed Agents session, the server-side conversation that Anthropic runs, as the backend.

The session's event log is the message list, and the transcript is `GET /v1/sessions/{id}/events`. The live tokens are the session's SSE (server-sent events) tail. On the browser side, the app keeps one httpOnly cookie holding the session id. In the streaming path, the only server code is a thin proxy, which exists to keep the API key out of the browser. The agent itself remembers the conversation.